Copying a digest out of an error message into your Helm command is risky for an MCP tunnel in Claude Enterprise, because the registry's value may come from a replaced chart. Trust your records or the MCP tunnel releases page for both the chart version and the digest. Should your command match them, the next contact is your Anthropic account team, and until they respond, an urgent change can use the chart address without `:<chart-version>` plus your verified digest. These steps apply to the error `chart reference digest mismatch`.